**How does a customer kick off linking? Is there an official widget for Claude's Linked billing, or do we design our own entry point?**

Customers start from a "Link your Claude organization" button that you add to your own product. Anthropic supplies its HTML, colors, and logo ready to copy, so there's no design to invent. Place it where your customers manage billing or integrations.

The click goes to your back end, which does the OAuth work: it creates a `state` value and a PKCE code verifier, sends a pushed authorization request to `auth.claude.com`, and redirects the browser to the approval page. Linked billing belongs to Claude Platform OAuth, a Beta Service whose endpoints, parameters, and behavior can change during the beta.